Trust and accountability are what one finance platform on the Claude Marketplace says its governance features support. According to its listing, governance is built in and is joined by human-in-the-loop processes, meaning processes in which people take part, so that teams keep visibility, oversight and control over activities driven by AI. The platform making this claim is BlackLine.